A person might ask for a song with its vocals removed, for a karaoke or instrumental version, for an a cappella, or for a track split into stems. MegaScenes' Vocal Remover plugin in the Claude marketplace has a component described as being for use on any of these requests, handing back a finished file. The component's name is `vocal-remover`.